A platform engineer at a logistics firm inherits an agent whose memories were set up by a colleague months ago. She wants her infrastructure code to read the details of that container, which already exists, without creating a new one.

The Anthropic Terraform provider, which is in public beta and may have breaking changes, has a data source for this called `anthropic_beta_memory_store`. It retrieves an existing memory store, a named container for agent memories. Its one required argument is `memory_store_id`, a string ID of the form `memstore_...`.

```hcl
data "anthropic_beta_memory_store" "existing" {
  memory_store_id = "memstore_..."
}
```

She replaces the placeholder with her store's ID. Her configuration must use `source = "anthropics/anthropic"`, the only official source address for the provider, and `terraform init` then installs it from the Terraform Registry.